Three people at a media startup each had a condition before adopting Claude. The lead engineer refused to accept a reduced feature set, the operations manager wanted logins handled by Amazon Web Services (AWS), and the finance lead wanted the spending to count against what the company had already committed to AWS.

Claude Platform on AWS, which Anthropic announced as generally available, addresses all three. Anthropic describes it this way: "Get the full set of Claude Platform features with AWS authentication, billing, and commitment retirement." Authentication goes through AWS IAM. Billing arrives on a single AWS invoice. Commitment retirement means that the amount paid counts toward the customer's existing AWS commitments. The engineer keeps the full Claude Platform, including Claude Managed Agents, Agent Skills, tool use, and code execution.